Debugging information for a security review workflow run can be found in the GitHub Actions logs, and a problem or question can be raised by opening an issue in the repository. Those are the two options offered under Support for users of the Claude Code Security Reviewer, in the README of its GitHub repository, anthropics/claude-code-security-review.